**Glossary: Five Terms for the Anthropic Terraform Provider**

**Anthropic Terraform provider.** A Terraform provider, currently in beta, that manages Claude Platform resources as code. It handles organization resources as well as Claude Managed Agents resources such as agents and environments. A change to any of them is reviewed, planned and applied the same way as a change to the rest of a team's Terraform infrastructure.

**Lock file.** The Terraform file to commit to version control alongside the configuration. During the beta, the provider's resource types and their arguments can change, and a committed lock file lets the team decide when to take on those changes.

**Profile.** A named configuration file in which the `ant` CLI stores a login. Running `ant auth login` at a terminal saves the login there, and the provider authenticates with it.

**Overriding variables.** The shell variables `ANTHROPIC_API_KEY` and `ANTHROPIC_AUTH_TOKEN`. When either one is exported, it takes precedence over the saved login, and the provider ignores the profile in its favor. Running `unset` on the exported variable hands control back to the profile:

```bash
unset ANTHROPIC_API_KEY
unset ANTHROPIC_AUTH_TOKEN
```

**Deletion protection.** A safeguard that is on by default for the environment and agent in the provider's quickstart configuration. While it is on, `terraform destroy` ends in an error. Turning it off takes two steps in order: write `deletion_protection = false` in both resource blocks and run `terraform apply`, and only afterward run `terraform destroy`. The two resources end differently, because the environment is deleted and the agent is archived.